**Imitating the marker format to save a round trip**

A developer writing a weekly digest for a translation agency thinks the paging markers look like encoded conversation IDs. He encodes an ID himself, hoping to skip straight to that point, and receives:

```text
Invalid pagination cursor for 'after_id'
```

This 400 `invalid_request_error` is how the Claude Compliance API's chat and chat message endpoints respond to an `after_id` or `before_id` value they cannot decode. The message names the offending parameter, which tells him where to look in the request.

A cursor is an opaque string, meaning its contents are not for the client to interpret or reproduce, and it must not be constructed from object IDs. The digest should copy `first_id` or `last_id` from the page it just received, send that value in the next request, and end when `has_more` is `false`.